Which models could run with US-only inference, and what did it cost? When Anthropic launched the option on February 5, 2026, it covered models released after February 1, 2026, and the price was 1.1x. The choice of where a Claude model processes a request is made through the Claude API's data residency controls, and the parameter that carries that choice is `inference_geo`.